Two bugs show up in a school district's script for collecting plugin builds: newer zips overwrite older ones, and one file that arrived with a success status is unreadable. The script trusts the file name in the response header and the status code.

Neither is reliable for archives downloaded through the Plugins API (Claude Enterprise only; Enterprise Admin API key with `read:plugins`). The `Content-Disposition` file name is derived from the plugin's name and is not unique, so each file should be named by plugin ID and version ID. An incomplete download can still have status `200`, and the response does not state the archive's size, so the test is whether the archive opens. In Python:

```python
import zipfile

path = f"{plugin_id}_{version_id}.zip"
with client.organization.plugins.versions.with_streaming_response.download(
    version_id,
    plugin_id=plugin_id,
) as response:
    response.stream_to_file(path)

with zipfile.ZipFile(path) as archive:
    print(archive.namelist())
```